Two thinking types cause trouble when testing preserved thinking on the Claude Messages API. Sending `enabled` to Claude Fable 5.2 yields a 400, and Claude Sonnet 5.5 will not take `block_binding` when the type is `"between_tools"`. The type to pair with `thinking.block_binding` (a beta field requiring the `thinking-binding-controls-2026-08-01` header) on a model that runs the preserved-thinking check is `adaptive`, written `"type": "adaptive"`.